**`sandbox_egress_restricted` (HTTP 403)**

`sandbox_egress_restricted` is one of two specific error codes for Update Workspace Member, the beta Claude API organization endpoint that assigns a new workspace role to a User. A response with this code has HTTP status 403, and the code is found in the body at `error.details.error_code`. The other specific code, `workspace_member_limit_exceeded`, uses status 400 instead.